An output length of 8,192 tokens was a beta capability for Claude Sonnet 3.5 when it reached the Claude API on July 15, 2024. Developers opted in through the `anthropic-beta` request header, and the value they gave it named both the model and the release date:

```
anthropic-beta: max-tokens-3-5-sonnet-2024-07-15
```

That opt-in value, `max-tokens-3-5-sonnet-2024-07-15`, remained necessary until August 19, 2024, when outputs of this length on Claude Sonnet 3.5 came out of beta.